**Where in the conversation does a new system message go if I want to redirect Claude during a tool runner loop?**

Place it after the current turn's tool results. In the beta SDK tool runner, you first take over the message history, meaning your code changes the conversation's messages itself, and then append the system message at that point. This works only on models that support mid-conversation system messages and tool changes.

Leave the original system prompt alone, since the runner has already sent it. On a message thread, which the runner uses by default where threads are available, the system prompt can't be edited. On models with preserved thinking, editing it invalidates the thinking blocks that follow, and the next request can get a 400 error.